**Effective limits, inheritance, and pending requests in the Spend Limits API**

In a Claude Enterprise organization, a member's *effective* spend limit is the one that currently applies to them. It can come from a per-user override, set on that member alone, or from inheritance. Once an override is deleted, the member falls back to their group, seat-tier, or organization default, and is unlimited if no level defines one. The Spend Limits API serves Claude Enterprise organizations only.

An administrator planning a temporary raise should read the effective limit first and record it for the rollback. With the Python SDK's `client.beta` namespace and a key that has `read:spend_limits`:

```python
client = anthropic.Anthropic()

rows = client.beta.organization.spend_limits.effective.list(
    user_ids=["user_01AbCdEfGh"], period=["monthly"]
)

for row in rows:
    if row.scope.type == "user":
        print(row.scope.user_id, row.period_to_date_spend, row.amount)
```

For rows whose `scope.type` is `"user"`, `scope.user_id` identifies the member and `amount` is the cap, with null standing for unlimited. The spend so far appears in `period_to_date_spend`, which is informational. It can show `"0"` for an active member, because a temporarily unavailable spend reading yields `"0"` and no error.

Limits and increase requests, in which members ask for a higher cap, are separate resources. Writing a limit with `POST /v1/organizations/spend_limits` changes the override while a pending request stays untouched. To settle the request and set the override in a single call, use `POST /v1/organizations/spend_limit_increase_requests/{id}/approve`.